A live demo shows `claude-opus-5-6` planning a trip in a browser. The audience watches an idle screen until each response finishes, and only then does the browser move. The developer wants actions to begin sooner.

That wait is the default: the tool runner in Anthropic's Python and TypeScript SDKs, which runs the agentic loop, runs a turn's calls after Claude's response ends. Early start lets it begin a call from the browser toolset or the computer toolset (both beta) while the response is still streaming.

Turning it on takes two options passed to the tool runner. In Python they are `stream=True` and `run_tools_eagerly=True`. In TypeScript they are `stream: true` and `runToolsEagerly: true`.

His loop needs adjusting as well. With `stream` set, each pass through the loop over the runner gives him a stream instead of a message.